**Question:** My teammate set up our EFS workspace, and its panel says "My organization (approved user profiles only)". Is that a misconfiguration?

**Answer:** That value is fine. To verify a workspace with Enterprise Frontier Safeguards (EFS), go to the Workspaces page in the Claude Console (https://platform.claude.com/settings/workspaces), open the workspace's side panel, and look at **Case review by**. Either of these readings passes the check:

- **My organization**
- **My organization (approved user profiles only)**

Yours shows the second one. This is one part of verifying the setup when you offer EFS to customers. You should still confirm that the bucket change took effect before you send real traffic.